**Q: I've been making weekly digests with Claude for a while, and now each department wants proper coverage. Do I have to start from scratch to get something bigger?**

No, you can continue the same conversation and expand the newsletter artifact, the interactive HTML digest that Claude already made, into a full online publication. Tell Claude to include more channels in its search and to create corresponding sections. Claude Academy's follow-up prompt reads:

```
Turn this artifact into a complete online publication with clickable sections and full articles. Give each department its own section with more in-depth analysis, charts, pull quotes, and context.
```

Name the extra Slack channels you want searched in the same message, so that the new department sections have material to draw from.